**Q: `max_retries=100` looks like a typo. Is it meant to be on every request in Anthropic's Python example for Claude Managed Agents async tools?**

It's deliberate, and it covers only replies to tool calls. Every `user.tool_confirmation` and `user.custom_tool_result` goes through one helper:

```python
def send(reply) -> None:
    client.with_options(max_retries=100).beta.sessions.events.send(session.id, events=[reply])
```

The extra retries exist because a call keeps waiting until it has an answer, so a reply that never gets through leaves the call open. The `user.message` that starts the turn doesn't use the helper. It is sent with a plain call and no retry override:

```python
message = {"type": "user.message", "content": [{"type": "text", "text": text}]}
client.beta.sessions.events.send(session.id, events=[message])
```